**When a pipeline run holds a build back**

A freshly uploaded plugin build whose content scan reads `errored`, still reads `processing`, or completed with `fail` or `unknown` should not be promoted to served version in that pipeline run. Save its version ID for follow-up. The results that permit promotion in the Claude Enterprise Plugins API are a `null` `content_scan` and a `completed` scan with `pass` or `warn`. This check follows two earlier steps: noting the plugin's `latest_version_id`, then sending the build to the upload endpoint.

```
POST /v1/organizations/plugins/{plugin_id}/versions
```